Choosing which meeting details an embedded Zoom meeting shows is done with a list of strings such as `'topic'`, `'host'`, `'mn'`, `'pwd'`, `'telPwd'`, `'invite'`, `'participant'`, `'dc'` and `'enctype'`. In Zoom Meeting SDK Web Component View, as the partner-built Zoom plugin for Claude documents it, that list sits inside the `customize` object given to `client.init()`, under the key `meetingInfo`.

```javascript
await client.init({
  zoomAppRoot: element,
  customize: { meetingInfo: ['topic', 'host'] }
});
```